One row per document and one column per schema column, kept in schema order from column B onward, is the grid that a reviewer sees in the tabular-review skill's workbook. Documents start at row 3 and are identified by name or path in column A. Above them sit the labels in row 2 and, in row 1, a merged work-product header drawn from the plugin config's `## Outputs`. The Excel Output Spec in anthropics/claude-for-legal names this sheet `Review`.